**My `settings.read` hook never seems to run at work. I load the mod with `--plugin-dir`, and the Claude Code debug log says the guard skipped it. What now?**

The fix goes through your administrator. On a Team or Enterprise login or a managed machine, Claude Code's built-in guard can skip a `settings.read` hook (the handler that changes or refuses the settings Claude Code or a mod reads) in a mod you install yourself or load with `--plugin-dir`.

When the debug log shows that skip, ask your organization's administrator to install the mod as one of the organization's mods. Separately, the hook needs Claude Code v2.1.304 or later to run when Claude Code reads settings or to use `e.layers`.